**Why a large MCP result turns into a file reference**

Suppose a Model Context Protocol (MCP) tool returns an entire database schema or a complete file tree, and the conversation in Claude Code shows only a pointer to a file. That happens because successful results above the default 50,000-character threshold are persisted to disk and swapped for a file reference. For tools whose output is unavoidably big but necessary, the server's author can raise the threshold on that tool. The setting for this is the `anthropic/maxResultSizeChars` annotation, declared in the `_meta` field of the tool's `tools/list` response entry.